Token Weather, a mod for Claude Code in anthropics/claude-code-playground, reads its `context` figures from `$.session.usage()`, and they match what the Claude Code status line shows as `total_input_tokens`, `context_window_size` and `used_percentage`. The call is free: the mod doesn't ask for a breakdown, so no token-count request is sent. The mod also doesn't call a model itself. It takes those figures and draws them as a context-window forecast in the band above the prompt.